**Which model IDs work with OpenTelemetry tracing on Claude Platform? I need the exact strings.**

Twenty models are supported, grouped here by family.

- **Fable:** `claude-fable-5-2`, `claude-fable-5-1`, `claude-fable-5`
- **Mythos:** `claude-mythos-5-2`, `claude-mythos-5-1`, `claude-mythos-5`, `claude-mythos-preview`
- **Opus:** `claude-opus-5-6`, `claude-opus-5-5`, `claude-opus-5`, `claude-opus-4-8`, `claude-opus-4-7`, `claude-opus-4-6`, `claude-opus-4-5-20251101`
- **Sonnet:** `claude-sonnet-5-6`, `claude-sonnet-5-5`, `claude-sonnet-5`, `claude-sonnet-4-6`
- **Haiku:** `claude-haiku-5-5`, `claude-haiku-4-5-20251001`

Two of these IDs carry a date suffix, `claude-opus-4-5-20251101` and `claude-haiku-4-5-20251001`, so copy them in full. OpenTelemetry tracing itself has stable status and covers Messages API requests, tool uses, and Managed Agents sessions through the Claude API and the Anthropic SDK.